The `/analyze-bond-basis` command of the LSEG Financial Analytics Plugin, found in Anthropic's anthropics/financial-services repository, draws on four kinds of LSEG tools: bond future pricing, bond pricing, yield curves and historical data. For domain knowledge, the command refers to a separate skill named `bond-futures-basis`, which covers basis mechanics and trading strategies.